**Must we call Anthropic's API directly to use Claude Mythos 5.2, or do cloud providers have it too?**

Cloud platforms carry it as well, although access is limited everywhere to organizations verified through Anthropic's verification programs. Besides the Claude API, a verified organization can use Claude Mythos 5.2 on Amazon Bedrock, Claude Models on Google Cloud (Anthropic managed), Claude Models on Google Cloud (Google managed), and Claude in Microsoft Foundry.

The model ID is `claude-mythos-5-2` on all of these but one. Amazon Bedrock takes an inference profile ID, such as `global.anthropic.claude-mythos-5-2`, and serves the model on the `bedrock-runtime` endpoint only.